# Decision guide: which setting controls a Claude Code subagent's model

Claude Code offers several ways to steer the model that subagents use. Match the goal to the setting.

**One delegation should use a different model.** Claude can pass a per-invocation `model` parameter when it starts the subagent. On an Agent tool call this must be an alias such as `haiku`; full model IDs and `inherit` are not accepted. The alias persists if the subagent is resumed or sent a follow-up message.

**One subagent should always use an exact version.** Because the parameter can't carry a full ID, set the `model` field in the subagent's definition, for example to `claude-sonnet-5`.

**All subagents, teammates, and workflow agents should share one named model.** Set `CLAUDE_CODE_SUBAGENT_MODEL` to that model and `CLAUDE_CODE_SUBAGENT_MODEL_FORCE` to `1`. This needs Claude Code v2.1.257 or later. Forks, and skills running in a subagent with `model: inherit`, stay on their parent conversation's model.

**Subagents should follow the main conversation.** Set only `CLAUDE_CODE_SUBAGENT_MODEL_FORCE` and leave `CLAUDE_CODE_SUBAGENT_MODEL` unset. Subagents then use the main conversation's model. The built-in Explore subagent is the exception and keeps its own rule: it uses the parent conversation's model, but when the parent runs Fable, Explore runs on Opus or stays on Fable depending on how you connect.

**The `opus` alias should mean a particular version on a provider other than the Anthropic API.** Set `ANTHROPIC_DEFAULT_OPUS_MODEL`. This matters when Claude Code can't determine the parent model's family, such as an Amazon Bedrock ARN it can't look up, because an `opus` subagent then falls back to its parent conversation's model. No other alias has this behavior.